**The advisor brevity line in the user message**

The advisor tool (`advisor_20260301`, beta on the Claude Messages API) lets an executor model ask a stronger advisor model for guidance, and a prompt can shorten that guidance. Of the placements Anthropic tested, a line in the user message was the most effective:

```text
(Advisor: please keep your guidance under 80 words. I need a focused starting point, not a comprehensive plan.)
```

An agent framework can prefix this line once and keep it there.